**Decision guide: which candidate first, and which way to move it**

In the Claude Security plugin for Claude Code, the attack-surface-analysis skill begins with Default Attack Surface Reduction, a stage that gates code reachable by default but unused by default functionality. The stage values a gate because it blocks access to every bug in the gated code, discovered or not, whereas a vulnerability report removes only one. These questions follow the guidance it gives Claude.

**Which candidate comes first?** Rank by code complexity times exposure. Parsing code reachable before authentication and without any victim action, called pre-auth 0-click, leads the list.

**Can an unauthenticated attacker reach the code?** If so, ask whether the developer meant that. Much code is supposed to be reachable pre-authentication and should stay there. Where the exposure was unintentional, move the code post-authentication in line with the developer's intention. For complex code, this is one of the two moves the stage names as highest leverage.

**Does reaching the code need a victim to do anything?** This is the interaction axis. Code that needs no victim action is 0-click, and moving complex code from 0-click to 1-click is the other highest-leverage move.

**Is the only available move deeper into the session?** The protocol session state depth axis has three positions: reachable at the first message, reachable only after negotiation, and reachable only in a deep, established session. The stage ranks it weakest of its four axes (the others are authentication, interaction and configuration gating) because state machines can often be driven cheaply. Prefer another axis when one is available. Session depth still has a use in ordering checks inside a pre-auth attack surface.